**Q: Do I need to work through Zoom's developer docs before the Claude Zoom plugin's `/start` command is any use?**

No. The `start` skill of the Zoom plugin, a partner-built Claude plugin in anthropics/knowledge-work-plugins, is written for use without reading the whole Zoom doc set first. Its description names three situations that call for it. One is choosing the right Zoom surface, meaning the Zoom product or interface that an integration is built on. Another is shaping the architecture of the integration. The third is routing into the correct implementation skill, one of the plugin's more specific skills such as `build-zoom-bot` or `setup-zoom-oauth`.